**Q: Subagents in Claude Code default to a small, cheap model, don't they?**

They don't. A subagent, which does a delegated job in its own context window and returns only its answer, runs on whatever model your main session is running unless it has its own definition that specifies one. Lydia Hallie's article "Maximizing the value of your Claude Code sessions" therefore suggests that a noisy job you hand off over and over should get a subagent definition of its own containing:

```
model: haiku
```

The article names `sonnet` as the alternative value.